A developer at a freight-forwarding company has handed a customs-paperwork job to an agent, and her dashboard needs to show what that agent is doing. So far she clicks a refresh button by hand and hopes that something has changed.

The fit is Stream Events, a beta endpoint of the Claude API for Managed Agents sessions. She sends a GET request and puts the session's identifier, a string, into the `session_id` path parameter:

```
GET /v1/sessions/{session_id}/events/stream
```

The response consists of server-sent events, meaning that the server pushes each event to her client over the connection. Every event has the type `BetaManagedAgentsStreamSessionEvents`, a union that covers user messages, agent responses, tool calls, status changes and other kinds of event. Her dashboard can read this stream and update as each event arrives.